The lone infrastructure developer at a small game studio wants to look up an existing connection between Anthropic and the studio's internal tool servers. He knows its friendly name and its hostname, and he wonders which one to give Terraform.

Neither works as the input. In the Anthropic Terraform provider, the `anthropic_beta_tunnel` data source represents an MCP tunnel, the link that lets Anthropic reach MCP servers inside a private network, and it has exactly one required argument: `tunnel_id`, a String holding the tunnel's ID in the form `tnl_...`.

```hcl
data "anthropic_beta_tunnel" "studio" {
  tunnel_id = "tnl_..."
}
```

The name (`display_name`) and hostname (`domain`) are read-only attributes that come back from the lookup. The read-only `id` attribute also holds the tunnel's `tnl_...` ID, so the same identifier is available there.